Giving AI the right context is a key AI fluency skill in the Claude Academy course AI Fluency for Scientists (beta). Context is everything Claude reads before it replies, including the message, the rest of the chat and attached files. The skill matters because AIs tend to give generic answers unless they have context about the user's work.